An organization may want Claude kept away from certain Microsoft 365 files and emails while employees keep their usual access to them. Owners and Primary Owners on Enterprise plans can do this with the beta feature called sensitivity label blocking. They link one Microsoft Entra tenant to their Claude organization and pick Microsoft Purview sensitivity labels. The restriction reaches the Microsoft 365 connector and Claude for Excel, PowerPoint, Word, and Outlook. It limits only what Claude works with, not Microsoft 365 permissions. Coverage is incomplete across files and surfaces, so the organization still needs its own access controls.